**Q: A colleague marked a control as Accepted risk last quarter on the claude.ai Security posture page. If I attest to it again as Completed, what happens to her entry?**

Provided the page does not refuse your save, your attestation's fields replace hers. Fields are the structured part of an attestation: the control, the value, when it was made, any end date, and the attesting account. Anthropic stores a control's latest attestation, so the stored value becomes Completed under your account.

The comment, meaning the written answer saved with the attestation, has three possible outcomes when someone attests again. It may be kept, replaced, or deleted, so do not count on her answer remaining after you save.